**Dealpuffin: A Coupon Marketplace Plugin for Claude**

Dealpuffin is a plugin in the Claude marketplace. Its listing describes it in one line as a "Saas coupon marketplace for early adopters." SaaS stands for software as a service, meaning software delivered online and usually paid for by subscription. A coupon or promo code in this setting is a discount on such a product.

A marketplace has two sides, and the Dealpuffin listing makes a claim about each of them.

The first claim concerns people looking for discounts. According to the listing, Dealpuffin helps Claude find real SaaS promo codes and claim them.

The second concerns founders, the people who build and sell SaaS products. The listing says Dealpuffin helps them with five jobs:

1. Listing their products.
2. Syncing billing coupons.
3. Publishing deals.
4. Attaching verified proof points, with MRR and uptime given as examples.
5. Managing reviews.

Two of those terms need a definition. MRR is monthly recurring revenue, the subscription income a business takes in each month. Uptime is a measure of how much of the time a service stays available. The words "real" for the promo codes and "verified" for the proof points are the listing's own descriptions of the service.

Both sides of the marketplace are served by the same two components. The listing states that all of this work, from claiming a code to handling reviews, runs through the Dealpuffin skill and a remote MCP server. MCP is the Model Context Protocol, the standard through which Claude calls tools provided by an outside service.